Automatic pause, part of risk detection in self-hosted Claude Managed Agents, has an immediate effect on work in progress: a pause stops the agent's running sessions. For that reason the best practice is to read findings before turning it on, so that you first see what risk detection flags for your particular agents.